**Changing an agent's model from Claude 4.5 to something newer**

*Quick one. Managed Agents. Do I toggle a thinking mode when I swap the model?*

Managed Agents picks the mode from the model generation:

| Agent's model | Thinking mode |
| --- | --- |
| Claude 4.5 models | Manual thinking, with a fixed budget that Managed Agents sets |
| Newer models | Adaptive thinking |

Manual thinking means Claude reasons against a token budget. Adaptive thinking has no such budget, and you steer depth and cost with effort. Moving the agent from a Claude 4.5 model to a newer one therefore moves it from the first mode to the second. In neither case can you pass `budget_tokens`, because extended thinking is a Messages API setting. Set effort on the agent's model.